To read the actual leaf entries of your organization's Access Transparency log (beta), request a binary run of consecutive leaves from the Compliance API. Parse the `application/octet-stream` body by reading a big-endian `uint16` length, then that many bytes for the entry, and repeating. Code written for the log's hash tiles can apply the same addressing, partial-form, caching, and error rules. This unit is the entry bundle, at `GET /v1/compliance/transparency_log/tile/entries/{index}`.